**Hours of conversation, hardly any tools**

Lena's negotiation-coaching agent on the Claude API talks with a user for hours and rarely calls a tool. To stay under the token limit, her code deletes the oldest messages, and the coach then loses the thread.

When dialogue is the primary context, compaction is the primitive worth trying first. It distills the context window into a high-fidelity summary so the agent can continue with minimal performance degradation. Tool-result clearing would have little to work on here, since it removes only old tool output.

Compaction is lossy, and the main risk is specific figures getting summarized away, such as the salary number a user mentioned early on. The summarizer prompt, default or custom, determines what survives, so Lena can experiment with the compaction `instructions` string and check the resulting summaries for those figures.